**Auto-continue when limits reset**

**Auto-continue when limits reset** is a checkbox on the session-limit card in the Code tab of the Claude Desktop app. While it is checked, the Desktop app retries the interrupted turn after the limit resets, and the card displays the retry time. Turning automatic continue off takes two steps: uncheck the box, and also turn automatic continue off in the Claude Code CLI.